Dev works on a training tool and wants the frames of whatever slides a presenter puts on screen during a meeting, not the faces of the participants. He also wonders whether he can assume a fixed frame size.

The zoom-meeting-sdk-windows skill, in the partner-built Zoom plugin of Anthropic's knowledge-work-plugins GitHub repository, treats this as screen share raw data capture. With the Zoom Windows Meeting SDK, it says to subscribe to this raw data type:

```
RAW_DATA_TYPE_SHARE
```

It also says to handle dynamic resolution, so Dev's code should not count on one frame size. The full walkthrough is the Share Raw Data Capture guide at `examples/share-raw-data-capture.md`, which deals with YUV420 frames from shared content. If no frames arrive, the skill directs developers to its Common Issues page.